**Briefing for contributors: credentials, security and licensing in claude-tag-plugins**

Anthropic actively maintains anthropics/claude-tag-plugins, the GitHub repository of plugins that link Claude Tag (@claude) to SaaS services. It accepts bug reports and pull requests, as described in CONTRIBUTING.md. Anyone working on the code should know three things.

**Authentication belongs to the runtime.** No plugin contains auth setup instructions. The runtime injects credentials into outbound requests. Plugins do mention variables such as `$DD_API_KEY`, `$ATLASSIAN_API_TOKEN` and `$BQ_TOKEN`, but their only job is to keep requests well-formed, so a placeholder value in them is possible.

**Scripts are rejected outside that runtime.** The bundled scripts send this header:

```
Authorization: Bearer ${TOKEN}
```

Outside the credential-injecting runtime, for instance in local development or in CI with no secrets configured, the token variable is either unset or a placeholder. Requests are then rejected with `401`. The README's instruction is direct: "Never commit real credentials; configure them through your runtime's secret injection mechanism." Security vulnerabilities are reported by following SECURITY.md.

**More than one license applies.** The repository is released under Apache License 2.0, set out in the LICENSE file. The claude-tag-data-viz plugin bundles four third-party JavaScript libraries, namely React, ReactDOM, react-is and Recharts, which stay under their original MIT licenses. Their attribution and license text are in NOTICE.